A community-center volunteer who codes on weekends has a Python function that welcomes members by name, and he wants Claude to be able to call it. In the Claude Agent SDK for Python he turns it into a custom tool, meaning a Python function that Claude invokes as needed, with the `@tool` decorator.

The decorator takes three arguments: a name, a description and an input schema.

```python
from claude_agent_sdk import tool

@tool("greet", "Greet a user", {"name": str})
async def greet_user(args):
    return {
        "content": [
            {"type": "text", "text": f"Hello, {args['name']}!"}
        ]
    }
```

The schema `{"name": str}` declares one string input, which the async function reads as `args['name']`. The function returns a dict whose `content` list holds a text item. To offer the tool, he adds it to a server with `create_sdk_mcp_server` and uses `ClaudeSDKClient`.